A shell hook that starts on-demand runners for a Claude Code self-hosted environment (public beta on Team and Enterprise plans) must cope with a spawn reason that is missing or unfamiliar. Anthropic may introduce new reasons, so branching code needs a catch-all case. The reason may also be absent, which the `:-` expansion handles. Whatever arrives, the `spawn-runner` hook still launches the runner. The variable these precautions protect is `CLAUDE_RUNNER_SPAWN_REASON`, supplied by orchestrators on Claude Code v2.1.318 or later.

```bash
reason="${CLAUDE_RUNNER_SPAWN_REASON:-}"
case "$reason" in
  server_retry) echo "Anthropic is retrying" >&2 ;;
  *) echo "reason: $reason" >&2 ;;
esac
# the runner starts after this block in all cases
```